A developer has built an automated agent that occasionally reaches a decision it shouldn't make alone, and he wants it to message a colleague and wait for a yes or no. HumanLayer once concentrated on this exact need. According to Anthropic's November 2025 article on startups building with Claude Code, after early progress landed HumanLayer in the F24 batch of the accelerator Y Combinator, the team went all in on providing an API and an SDK (software development kit). These let AI agents contact humans for feedback, input and approvals across Slack, email, SMS and other channels. The focus grew out of Dexter Horthy's observation that companies were uneasy giving AI unsupervised access to sensitive operations. The team later began exploring other product ideas.